`ReAct_Agent.ipynb` is a notebook in the Claude Cookbooks that shows how to use LlamaIndex's `ReActAgent` with Tools and QueryEngine Tools. It is the fourth of six cookbooks in the `third_party/LlamaIndex` folder of `anthropics/claude-cookbooks`, all of them about building LLM applications using Anthropic and LlamaIndex. LlamaIndex itself is a data framework for LLM-based applications that benefit from context augmentation.